**Q: Our mid-conversation effort switch works with Claude Opus 5, Sonnet 5.5 and Haiku 5.5 on the Claude API. Will it port to Amazon Bedrock?**

Not with those three models. The Claude API supports per-message effort in beta on Claude Opus 5, Claude Sonnet 5.5 and Claude Haiku 5.5, but none of them appears among the supported models for Amazon Bedrock or for Amazon Bedrock (`bedrock-runtime`). Per-message effort is the `role: "system"` message that carries a new `output_config.effort`. On Amazon Bedrock, Claude Opus 5 answers such a message with a 400 error, `Extra inputs are not permitted`. Claude Opus 5.5 and Claude Fable 5.1 are supported on both Bedrock options, and Claude Sonnet 5.6 is supported on `bedrock-runtime`. Claude Platform on AWS, a separate platform, supports all three of your current models.